A hepatologist's drug is known to disturb certain lab results, and her draft mixes rules for lowering the dose with a repeated list of reasons to pull people from the trial. The FDA Clinical Protocol Template in the clinical-trial-protocol skill of Anthropic's anthropics/healthcare repository separates these in Section 6.1.2. It asks writers to address dose modifications for specific abnormal laboratory values of concern, or other adverse events (AEs) known to be associated with the planned study intervention. If appropriate, a dose de-escalation schema with intervention modifications is provided too. Reasons for withdrawing participants are not to be restated in 6.1.2; the relevant sections are cross-referenced instead. She keeps the lab-based dose reductions, adds a step-down schema, and replaces the withdrawal list with a cross-reference.